Neither the `ant` CLI worker nor an SDK worker is the right pick in one specific setting for self-hosted Claude Managed Agents sandboxes (beta). There, you build the worker yourself on the Environments Work endpoints rather than starting a packaged one. The setting is Claude Models on Google Cloud (Anthropic managed), whose users should implement their own worker.